**Q: My provisioning script for Claude Tag sometimes runs twice, and a few of our channels were already added by hand in claude.ai. I'm assuming it's safe to call the set-up endpoint again on those. Is it?**

Yes. The Set Up Slack Channel endpoint in the Claude API beta, POST `/v1/organizations/claude_tag/slack_channels`, sets a Slack channel up for Claude Tag and returns the channel with its identifier. When the channel is already set up, the endpoint returns the existing channel, so the request can be repeated. That holds however the channel came to be set up: in claude.ai, by Claude's first use in the channel, or by an earlier request from your script.